**Which command starts the cloud review in Claude Code**

To have reviewer agents examine a branch or pull request in the cloud, a Claude Code user needs the ultrareview feature, which is in research preview. It is reached through the code review command with the word `ultra` added, written `/code-review ultra`. Accounts that have ultrareview available also get a shorter spelling, `/ultrareview`, which is an alias and not a separate feature. The alias depends on that account availability.